A hobbyist named Ingrid is writing a Java study companion on top of Claude. She has stitched together her own code so that Claude can keep notes about a learner's progress, and she separately wants control over how Claude's thinking is displayed in responses. Her project uses version 2.15.0 of the Anthropic Java SDK.

Two releases from March 2026 address these needs. Version 2.16.0, dated 2026-03-06, added client support for memory tools, which is the feature to evaluate in place of her home-made note-keeping code. Version 2.17.0, dated 2026-03-16, reflected the general availability (GA) of the thinking display setting.

If Ingrid only wanted memory tools, 2.16.0 would be the minimum version. Because she wants the generally available thinking display setting too, she should move her dependency to 2.17.0 or newer.